**I'm new to this. If our company gets Anthropic's HIPAA coverage for Claude Code, does that include everything we plug into it, like MCP servers and the IDE extension?**

It does not. On HIPAA-ready Claude Enterprise plans, Anthropic's business associate agreement (BAA) can cover Claude Code (local mode) and Claude Cowork (local mode), meaning the tools running on a member's own computer, on the conditions Anthropic sets out. Several things fall outside that coverage: cloud sessions, IDE extensions, beta features, connectors, MCP servers, plugins, and skills. An MCP server or an IDE extension therefore isn't covered, even when local Claude Code itself is.